**Size and duration of the end-to-end evaluation in the Claude Cookbook RAG guide**

The end-to-end evaluation in the Claude Cookbook guide "Retrieval augmented generation" (RAG, July 2, 2024) ran over 100 questions, taking roughly 4 to 6 seconds each in the recorded run with Claude 3 Haiku generating and Claude 3.5 Sonnet judging. At checkpoints it printed a running accuracy:

```
Processed 90/100 questions. Current Accuracy: 0.8000
```

The guide warns that a full run takes a while and may hit rate limits depending on your usage tier. It suggests skipping the full end-to-end evaluation if you want to conserve tokens.